A `BetaManagedAgentsAgentCustomToolUseEvent` with no result yet takes one of four paths in a C# client of Claude Managed Agents (beta), chosen by its evaluated permission. `"allow"` runs the tool immediately. `"ask"` collects a decision and sends a confirmation. `"deny"` sends nothing, as the server answers the call. Everything else, null included, throws before the tool runs. Here `closed` holds IDs that have results, `approved` holds allowed calls awaiting the server's echo, and `Run`, `Approve` and `Confirm` are your helpers.

```csharp
case BetaManagedAgentsAgentCustomToolUseEvent call when !closed.Contains(call.ID):
    if (permission == "allow") await Run(call);
    else if (permission == "ask")
    {
        bool allowed = Approve(call.Name, call.Input);
        if (allowed) approved[call.ID] = call;
        await Confirm(call.ID, allowed);
    }
    else if (permission != "deny")
        throw new InvalidOperationException($"Not running {call.ID}: its permission is '{permission}'");
    break;
```